A solutions architect named Kwame keeps hitting the same three questions while sketching a design for a client: how will one AI agent use outside tools, how will two agents share what they know, and how will one hand a task to another? He wants to see these things working, not just diagrammed.

Anthropic and Google Cloud address this in their on-demand webinar "Deploying multi-agent systems using MCP and A2A with Claude on Vertex AI." It covers the practical implementation of multi-agent systems with two standards, Model Context Protocol (MCP) and the Agent-to-Agent protocol (A2A), used with Claude on Vertex AI. The presenters rely on live demonstrations and real-world examples to show how MCP and A2A enable tool integration, context sharing and task delegation between agents. Those three capabilities match Kwame's questions, so he can watch the demonstrations before settling his design.